**I wrote a local MCP server whose cleanup tool lists a dry run as its default. After I updated Claude Desktop, the tool actually made changes! I thought the app filled in defaults for me?**

It used to. Claude Desktop v19.28495.1 (2026-12-15) stopped adding default values for optional arguments that Claude leaves out when it calls a local MCP server. The reason was that those added values could clear fields or archive records.

Your server now receives the call without the omitted argument. If it only lists a dry run as the default and never applies that default itself, it acts for real. Change the server so that it applies its own defaults when an optional argument is missing, and check your other local servers for the same gap.